# Troubleshooting: a TypeScript Agent SDK hook logs `undefined` for `file_path`

**Symptom.** One logging function serves several hook events in the TypeScript Agent SDK, and some of its lines show no path:

```typescript
function logPath(input: any) {
  console.log(input.hook_event_name, input.file_path);
}
```

**Cause.** The hook input types do not all define `file_path`, and those that do differ on whether it is required.

**If the event is `"ConfigChange"`:** `ConfigChangeHookInput` marks `file_path` as optional, so an undefined value is valid. Log `source` as well. It is required and is one of `"user_settings"`, `"project_settings"`, `"local_settings"`, `"policy_settings"` or `"skills"`.

**If the event is `"CwdChanged"`:** `CwdChangedHookInput` has no `file_path`. Its two strings are `old_cwd` and `new_cwd`.

**If the event is `"FileChanged"`:** `file_path` is required on `FileChangedHookInput`. The companion field is `event`, and a comparison against it must use `"change"`, `"add"` or `"unlink"`. A test for `"delete"` never matches.

**If the event is `"InstructionsLoaded"`:** `file_path` is required on `InstructionsLoadedHookInput`, but the similarly named `trigger_file_path` and `parent_file_path` are optional, as is the string array `globs`. The other required fields are `memory_type` (`"User"`, `"Project"`, `"Local"` or `"Managed"`, all capitalized) and `load_reason` (`"session_start"`, `"nested_traversal"`, `"path_glob_match"`, `"include"` or `"compact"`).

**Fix.** Type the parameter and narrow it:

```typescript
function logPath(
  input:
    | ConfigChangeHookInput
    | CwdChangedHookInput
    | FileChangedHookInput
    | InstructionsLoadedHookInput
) {
  if (input.hook_event_name === "CwdChanged") {
    console.log(input.old_cwd, input.new_cwd);
  } else if (input.hook_event_name === "ConfigChange") {
    console.log(input.source, input.file_path ?? "no path");
  } else {
    console.log(input.hook_event_name, input.file_path);
  }
}
```